Commerce agent, a use-case guide on Claude Platform, explains how to build two kinds of agent with Claude: shopping agents and merchant agents. The starting point is an open-source blueprint. That blueprint runs on the Messages API, on the Claude Agent SDK, and on Claude Managed Agents, which are the three paths for building with Claude, ordered here from most developer control to most work offloaded to Anthropic.